**Message history growth in the tool runner baseline**

The message history of the Anthropic Python SDK's beta tool runner (`client.beta.messages.tool_runner`) gained two messages per turn in the no-compaction baseline of the Claude Cookbook compaction tutorial, published November 24, 2025. With `claude-sonnet-4-6` processing 5 support tickets, the count went 1, 3, 5, 7 over the first four turns and kept that pace to the end. Turn 1 had 1 message and turn 37 had 73. Compaction, which clears the history and resumes from a summary, was not enabled for this run.